A small team runs a recipe app that asks Claude to suggest weeknight dinners. They want to bring their integration up to date, and one engineer proposes shipping the library bump on Monday and fixing whatever breaks later that week.

Moving a Claude API integration from API version `2023-06-01` to `2026-10-21` has a set order, and that plan splits two parts that belong together. The three steps are:

1. Switch to `2026-10-21`, either by upgrading the Anthropic SDK or, without an SDK, by setting the `anthropic-version` header.
2. Update the code for each breaking change that affects it, and make the code changes that the new SDK or `ant` CLI version needs.
3. Test the integration against `2026-10-21` before releasing.

The version upgrade from step 1 should be released together with the fixes from step 2, so the recipe team ships both in one release after testing.